Elias uses an OAuth 2.0 server whose rule editor handles "this claim equals that value" easily but makes prefix matching awkward. He must turn away Claude identity tokens from other organizations, since all of them come from the same Anthropic issuer.

Claude Tag identity tokens offer a claim suited to an equality rule. Every token carries the organization ID in its `tenant` claim. Pinning `iss` to `https://identity.anthropic.com/agents` and rejecting any token whose `tenant` isn't his organization ID is equivalent to checking the subject prefix.

Elias can find the ID in two places when he opens **Connect an authorization server** on the **Federated agent access** page. The **Set your authorization server to accept these values** card has a **Tenant ID for tokens** row. The ID is also the value between `/org/` and `/agent/` in the **Subject prefix**, `wimse://identity.anthropic.com/org/<your organization ID>/agent/`.